**Q: For session resources in the Claude API beta, am I right that `POST` both adds a resource and updates one, depending on the URL?**

That's correct. A `POST` to the session's `/resources` collection adds a resource, and a `POST` to the path that ends in a `{resource_id}` updates that resource. The five endpoints are:

```http
POST   /v1/sessions/{session_id}/resources                 # Add Session Resource
GET    /v1/sessions/{session_id}/resources                 # List Session Resources
GET    /v1/sessions/{session_id}/resources/{resource_id}   # Get Session Resource
POST   /v1/sessions/{session_id}/resources/{resource_id}   # Update Session Resource
DELETE /v1/sessions/{session_id}/resources/{resource_id}   # Delete Session Resource
```

`GET` follows the same split, listing on the collection path and retrieving one resource on the longer path. Removing a resource takes `DELETE` with both the session ID and the resource ID.